`predefined_agents` entries under `subagents` come in three shapes in a Claude Managed Agents (beta) `multiagent_20261001` block. A bare ID string such as `"agent_abc123"` names a stored agent. An agent reference, `{type: "agent", id, version?}`, names one with an optional version. The entry `{type: "self"}` lets the coordinator, the agent doing the delegating, spawn copies of itself; a roster holds at most one of these. One list can mix all three, as in this Python fragment:

```python
"predefined_agents": [
    reviewer.id,
    {"type": "agent", "id": test_writer.id, "version": 4},
    {"type": "self"},
],
```